To get from a portfolio company's financial package to a view of its trends, Claude is given an ordered procedure. It first takes in the package, then extracts KPIs (key performance indicators) and analyzes variances, then flags issues and writes a summary, and finishes with trend analysis. This four-step workflow is laid out in portfolio-monitoring, a skill published in the GitHub repository anthropics/financial-services.